A travel-itinerary app connects to several outside account providers, and all of them send people back to similar callback pages. Its developer has been guessing which provider a response came from by stuffing hints into the callback path.

For responses from Claude Platform OAuth, a Beta Service, the redirect itself identifies the issuer. The service implements authorization server issuer identification, RFC 9207, so each redirect from `auth.claude.com` to the app includes an `iss` parameter.

"Every redirect" covers failures as well as approvals. When a person declines, for instance, the redirect URI receives `error` (here `access_denied`), `error_description`, `state`, and `iss` as query parameters. The callback handler can read `iss` on both paths. One case produces no redirect at all: when the `request_uri` from a pushed authorization request is expired or already used, `auth.claude.com` displays an error page instead.